**The `mcp_servers` field of a Managed Agents agent**

`mcp_servers` is an array in the example response of Get Agent (`GET /v1/agents/{agent_id}`), a beta endpoint of the Claude API. It lists the agent's MCP servers. The example holds one server, described by three keys: `name`, `type` and `url`.

```json
"mcp_servers": [
  {
    "name": "example-mcp",
    "type": "url",
    "url": "https://example-server.modelcontextprotocol.io/sse"
  }
]
```